Rafael wrote a prompt that has Claude pull the date, time and party size from restaurant booking messages. He tried it with "Table for four, Saturday at 7," got a perfect result and scheduled the release for the next morning.

One successful trial is weak evidence. Testing a Claude prompt once and deciding it is good enough carries a significant risk that the prompt breaks in production when users provide unexpected inputs. Rafael's sample was tidy, while his diners may ramble, change their minds mid-message or leave out the time, and his single test says nothing about those cases. The alternative is prompt evaluation: he runs the prompt through an evaluation pipeline, which is automated testing that scores it across a wide range of scenarios, and revises it based on the scores. This costs more effort upfront and lets him catch issues before they reach production.